`max_uses` on the Claude Messages API web search tool is counted per turn, and one turn may cover multiple requests. A request belongs to the ongoing turn if it resumes after `pause_turn`, or if its final message holds nothing but `tool_result` blocks. Searches made in the turn's earlier requests count toward the limit. The exception is earlier searches that Claude ran from code execution through dynamic filtering, where code filters results before Claude reads them.